# Worked example: following one MCP App dashboard view around Claude

A sales dashboard built with the MCP Apps SDK declares both `inline` and `fullscreen`. It runs in Claude on the web, in a conversation that has the side panel. Its view, the rendered instance of the dashboard's UI, logs the host context with this TypeScript, which needs `@modelcontextprotocol/ext-apps` 1.4.0 or later:

```ts
function layOut() {
  const context = app.getHostContext();
  console.log(context?.displayMode, context?.containerDimensions);
}
app.addEventListener("hostcontextchanged", layOut);
await app.connect();
layOut();
```

1. **In the conversation.** The mode is `inline`, and `containerDimensions` gives `width` and `maxHeight` in pixels.
2. **The user clicks the expand button.** Claude shows this icon above an inline view. It opens the view in the side panel, or full screen where the panel can't open. The mode becomes `fullscreen`, and `containerDimensions` gives `width` and `height` once Claude has measured the container.
3. **The user drags the panel's edge.** The size changes while the mode stays `fullscreen`.
4. **The user moves the view to full screen.** The view now fills the chat area, yet `displayMode` still reads `fullscreen`. That field can't separate the panel from full screen, so the dashboard picks its column count from `containerDimensions`.
5. **A new tool call opens a new view that replaces this one.** Because the old view supports `inline`, it goes back to the conversation, and its `displayMode` becomes `inline`.

Across these steps the mode changed twice and the size changed more often. Narrowing the window is another trigger. A real `layOut` function should redo the layout on each `hostcontextchanged` event and not only at startup.